**Q: A reviewer told me to use `BetaContainerSkill` in our Go code, but every older snippet I have says `BetaSkill`. Are these two different types?**

They are the same type under an old and a new name. `BetaSkill` was the beta Messages type for the container Skill reference, and Anthropic's SDK releases of August 27, 2026 renamed it `BetaContainerSkill`.

For Go, the new name arrived in version 1.68.0. The other SDKs picked it up in Python 1.2.0, TypeScript 0.122.0, Java 2.59.0, Ruby 1.67.0, and C# 12.44.0. Your reviewer is right if the project is on one of those releases: wherever the code refers to the container Skill reference as `BetaSkill`, write `BetaContainerSkill`. Snippets with the earlier name reflect SDK versions from before the rename.